**Taking away just the typing action from a desktop agent**

*Hi! My little Claude agent only has to click around a dashboard, so I'd rather it couldn't enter text. Do I need to list everything it is allowed to do?*

No, list only what you're changing. On the `computer_toolset_20260801` entry, `configs` is keyed by member name, a member being one action of the computer use toolset:

```json
{
  "type": "computer_toolset_20260801",
  "configs": { "type": { "enabled": false } }
}
```

Here the inner `type` key is the member that types literal text. Each of the 17 members, `zoom` among them, begins with `enabled` as `true` and `defer_loading` as `false`; the latter is the setting for tool search. Whatever you leave out of `configs` keeps those defaults, so the other 16 actions, including `key` for key presses, remain available.